# How to hand over billing duties in the Claude Console

When responsibility for payments moves from one person to another, both the Claude Console role and the billing email need attention. They are handled in different ways.

1. **Find an organization Admin.** Managing users and their role assignments is an Admin permission. Because an Admin can perform every action available to the User, Developer, and Billing roles, the same person can also manage billing details during the transition.

2. **Assign the Billing role to the incoming person.** This role lets them manage billing details and view usage and cost data. It includes the playground and the ability to view MCP (Model Context Protocol) tunnels as well.

3. **Explain the role's reach.** An organization-level Billing role holder can view cost, usage, and limit values across all Workspaces. There is one explicit restriction to mention: Billing cannot access the Claude Code workspace in your organization.

4. **Remove the role from the outgoing person.** An Admin changes that person's role assignment.

5. **Update the billing email separately.** Taking away a Billing role, or an Admin role, does not automatically update the billing email held in Anthropic's payment processor. If the outgoing person's address was the billing email, it stays in place after step 4. To change the primary billing email address, contact Anthropic's Support Team at https://support.claude.com/en/articles/9015913-how-to-get-support. Use the same route to add more billing contact emails, for example if two people in finance should both be listed.